**ADA/WCAG compliance in Anthropic's retail guide**

ADA/WCAG compliance is the accessibility requirement that Anthropic's Enterprise AI Transformation Guide for Retail applies to retail AI. Under it, the guide says, AI chatbots, product recommendation interfaces and voice assistants must work with screen readers, support keyboard navigation and meet accessibility standards. It also tells retailers to include accessibility testing in the AI pilot phase and not to treat it as an afterthought.